**Making an old cloud credential stop working on developers' computers**

A credential deleted from a computer's Claude Code managed settings may remain usable. Any session, background job, or program that already holds it can continue with it, even against the base URL on the Enterprise Admin Console's **Connection** page. To end its use, also revoke it at your cloud provider. Administrators meet this when they take out a variable like `GOOGLE_APPLICATION_CREDENTIALS` because it blocked the console connection, which happens if the base URL isn't the provider's own service address. After the removal, developers need to start Claude Code again.